The person who owns AI spend at a retail chain has capped every member's usage. Teams are about to start delegating tasks to Claude in their Slack channels, and she figures the existing caps will keep that spending in check.

Member caps are the wrong control here. Claude Tag, the Slack product in beta on the Team and Enterprise plans, bills channel usage to the organization rather than to individual seats, so that usage does not sit under member caps. Claude Tag carries its own limits, organization-wide and per channel, with admin alerts at 75% and 95%. She should set those limits alongside the existing caps and keep them in her spend review.

Direct messages and the assistant panel are the exception. Usage there counts against the member's own seat and its limits, not the Claude Tag balance.